**Q: New to this. Can a Managed Agents agent on Amazon Bedrock get memory tools through Anthropic's Terraform provider, and what is there to configure?**

A: It can. The `anthropic_beta_bedrock_agent` resource supports a memory toolset, which goes in the `tools` list as `memory_toolset_20261030`. The toolset has two attributes, and neither is required. The first, `configs`, is a list of per-tool configuration overrides, and a null value there is treated as an empty array. The second, `default_config`, is the default configuration applied to all tools in the set.

```terraform
tools = [{
  memory_toolset_20261030 = {
    default_config = { enabled = true }
    configs        = [{ name = "memory_delete", enabled = false }]
  }
}]
```

The provider is in public beta, so breaking changes may require updates to your configuration.